Before committing a quarter of engineering time, a backend engineer at a small software firm wants to learn from people who have already built a system that turns users' agent interactions into reusable data context. He has limited hours for conference talks and prefers one that admits what went wrong.

The Code with Claude session on Hex's dreaming infrastructure is described in those terms. Its description calls it "Extremely practical for building dreaming systems, including missteps." In Hex's case, the description says, dreaming infrastructure transforms end-user agent interactions into trusted, governed data context validated by the data team. The judgment that the talk is practical is the description's own claim, and so is the statement that missteps are covered. He can find the session, titled "Do agents dream of data models" in its page address, at https://claude.com/code-with-claude/session/sf-ext-do-agents-dream-of-data-models.